**Q: I run Claude Code through Vertex AI, and tool search seemed to switch off when I upgraded to 2.1.119. Why did that happen, and can I get it back?**

A: The change was deliberate. Claude Code 2.1.119 disabled tool search by default on Vertex AI in order to avoid an unsupported beta header error. The feature was not removed; it became opt-in on that platform, and you opt in with `ENABLE_TOOL_SEARCH`. Keep the reason in mind before turning it on, since the default was changed to avoid that header error. The new default in 2.1.119 was specific to Vertex AI.